**Keeping cost correct after swapping models**

Hill-climbing rounds change a Claude-powered app and rerun a fixed eval, and a change of model should never leave the old rate in the cost figures. The `/claude-api hillclimb` layout prevents this by deriving `cost_usd` separately for every row of `results.jsonl`: the row's token `usage` is priced for the row's own model, and `judge_usage` is priced for `judge_model` if the row has them. For this to work, the runner copies the model name out of the API response rather than its configuration and writes it to the row's `model` key.